**Finding the clauses that accompany Anthropic's commercial data processing terms**

Someone reviewing the contract for Claude for Work or the Claude API may ask what accompanies Anthropic's data processing terms and how those terms enter the agreement. They enter automatically, as part of the Commercial Terms of Service. What gets incorporated is the Data Processing Addendum (DPA) with Standard Contractual Clauses (SCCs), so the clauses arrive along with the addendum. Customers who use Claude by way of a third-party platform or service provider are governed in those cases by that platform's terms.